`IZoomVideoSDKAudioHelper::setExternalAudioSource()` in the Zoom Video SDK for Windows takes a virtual mic (an object that injects custom audio) and makes it the audio source. Its return type is `ZoomVideoSDKErrors`. In the Zoom plugin's "Send Raw Audio" example, anything other than `ZoomVideoSDKErrors_Success` is printed and the function exits, so audio is never started after a failed call.

```cpp
ZoomVideoSDKErrors err = audioHelper->setExternalAudioSource(virtualMic);
if (err != ZoomVideoSDKErrors_Success) {
    std::cout << "setExternalAudioSource failed: " << err << std::endl;
    return;
}
```